Two shells that send commands to the same Model Context Protocol (MCP) connection don't run in parallel: the later command waits in a queue behind the call in flight. If that call is parked on an unanswered elicitation, new calls on the connection are refused instead of queued until the answer arrives. Separate connections keep working during a long call. This is the one-call-at-a-time rule for each connection in the experimental `mcpdo` client.